**When a member requests Verified status or appeals in the Claude directory**

A request for Verified status and an appeal of a directory decision are both examples of cases that an organization's member can open in the Claude directory. The Compliance API logs each opening with an identifier such as "dcas_01HX..." in `case_id` and one of five `case_type` values: `verified_request`, `appeal`, `upload_hosts_request`, `oauth_app_review` or `unspecified`. In the results of `GET /v1/compliance/activities`, these records have the type `claude_directory_case_created`.